**I noticed `!fork` among Claude's commands in our Slack. When would I actually reach for it?**

Use it when a discussion has outgrown the thread it started in. In Claude Tag (Claude in Slack), `!fork` continues a thread's conversation in a new thread, either in the same channel or in another one. Typical cases include:

- A bug report that turns out to belong in the channel of the team that owns the problem.
- A request that a different team should pick up.
- A side question that deserves a thread of its own.

For the bug report case, you might send this from inside the thread:

```text
@Claude !fork #payments summarize this bug for the owning team
```

The original thread must be in a public channel, and Claude must already be part of it.